Manufacturers who want help drafting quotes, quality reports and supplier requests from the software they already use are the audience for a plugin Anthropic released on November 12, 2026. Pricing a new job sits at one end of the work it covers, and diagnosing a stopped machine sits at the other. Seventeen skills handle the tasks, and four connectors link Claude to manufacturers' systems. Anthropic named the plugin Claude for Manufacturing.